Two engineers at a retailer disagree about how to run the pieces that connect Claude to their private MCP (Model Context Protocol) servers. One wants to use their Kubernetes cluster; the other has a spare VM and prefers to keep it all on one machine.

MCP Tunnels, in private beta, supports both. Helm on Kubernetes is recommended for most customers: it automates tunnel provisioning and certificate renewal and stores credentials as Kubernetes Secrets. Docker Compose is meant for single-host or VM deployments, which matches the spare VM. The choice should follow their infrastructure. Either way, these are reference deployments, and the retailer is responsible for adapting the one it picks to meet its organization's security requirements.